**Sequencing a rollout with a brand-new issuer**

Requests through a Claude Enterprise MCP tunnel fail when the deployed server certificate comes from a certificate authority (CA) that isn't active there, so a rollout with a new issuer handles the CA first. Print the fingerprint of `ca.crt`, get an Owner to add the file, and check your fingerprint against the tunnel's. Then let 1 minute pass, because the change can take time to apply. Deployment comes only after this task, adding a CA to the tunnel, is finished.